# When Claude calls the web fetch tool

The web fetch tool retrieves the full content of webpages and PDF documents. It is a server tool, so the Claude API performs the fetch during the request. Listing it in a Messages API request makes it available, and the model then decides from the prompt whether to use it. For a supported model such as `claude-opus-5-6`, the deciding question is whether the request points at a particular page or document.

**A URL is present.** An address in the conversation, or in the result of an earlier tool call, identifies a specific page. "Summarize this article: `<url>`" causes a fetch.

**A resource is named without a URL.** Users often refer to a particular article, a README, a pricing page or a documentation section without linking to it. Claude fetches such a resource when the web search tool is enabled as well, because search lets it locate the page first.

**No page is referenced.** General-knowledge and open-ended questions do not lead to a fetch. Claude answers "What are best practices for REST API design?" directly, even with the tool in the request.

This Python SDK call illustrates the first case. It uses the basic version of the tool, `web_fetch_20250910`, and allows up to five fetches in the turn:

```python
import anthropic

client = anthropic.Anthropic()

response = client.messages.create(
    model="claude-opus-5-6",
    max_tokens=4096,
    messages=[
        {
            "role": "user",
            "content": "Please analyze the content at https://example.com/article",
        }
    ],
    tools=[{"type": "web_fetch_20250910", "name": "web_fetch", "max_uses": 5}],
)
print(response)
```

Replacing the tool entry with `{"type": "web_fetch_20260318", "name": "web_fetch"}` selects the version with dynamic filtering, in which Claude trims fetched content with code before it enters the context window.